A customer-support chat written in Go saves each conversation turn as its own JSON row. When restoring one message for the Claude API, the developer unmarshals the row and then attaches the raw JSON, as he does for whole requests. What the SDK sends still doesn't match the row.

The two-call pattern of `UnmarshalJSON` followed by `param.SetJSON` doesn't suit a value that is itself a union, such as a single `MessageParam` or `ToolUnionParam`. A union holds one of several variants. If `UnmarshalJSON` fills a variant, the Anthropic Go SDK sends that variant instead of the raw JSON. For these values he skips `UnmarshalJSON` and makes only one call:

```go
// b holds the stored JSON for one message
var msg anthropic.MessageParam
param.SetJSON(b, &msg)
```

`param.SetJSON` comes from `github.com/anthropics/anthropic-sdk-go/v2/packages/param` and requires SDK v1.20.0 or later.